A lecturer wants to explain to her seminar what happens, in order, while the computer spends hours on their open problem.

The `/math-proof:siege` skill of the math-proof plugin for Claude Code runs a loop over rounds 1 to MAX_ROUNDS (14 by default). Each round has four steps.

- **(a) Plan.** One `math-proof-judge` sub-agent is launched with the plan brief and writes the round's self-contained questions, called queries.
- **(b) Check.** The bookkeeping script `ledger.py` appends the round's ledger lines and prints a verdict on what happens next.
- **(c) Wave.** Workers answer the round's queries, one worker per query file.
- **(d) Screen.** Nothing is launched, because the next round's judge screens the answers; `state.md` is updated and the loop continues.

The main session does none of the mathematics itself.